An angel investor who has backed only software companies is weighing a first bet on a physical product. He wants to hear the argument from founders who chose to build a device around an AI model.

Gambit Robotics, maker of a Claude-powered kitchen device, makes that argument in Anthropic's case study. Gambit sees hardware as the next big wave for AI. Its reasoning is that as models get cheaper and more capable, the physical devices around them matter more. Co-founder Nicole Maffeo named three requirements for the model inside such a product: "If you're building hardware that operates in the real world, you need a model that can reason under uncertainty, maintain long-running context, and communicate clearly with humans." She added, "That's where Claude stands out." These are Gambit's own views.